The text watermark from Anthropic is found in the output of supported Claude models, and it does not alter the meaning of that output. Quality and readability are unaffected as well. A product description or an explanation generated by a supported model says the same thing, is as good, and reads as easily with the watermark in it.